To give members a group of skills in one upload in Claude for Government, put each skill in its own folder under `skills/`. Every folder gets a `SKILL.md` whose frontmatter `name` equals the folder's name and which also has a `description`; reference files sit next to it. Leave out scripts and binary assets, which cause rejection. A minimal `acme-skills.zip` contains these paths:

```text
.claude-plugin/plugin.json
skills/brand-guidelines/SKILL.md
skills/brand-guidelines/palette.csv
```

With `{"name": "acme-skills", "version": "1.0.0", "description": "Agency writing skills"}` as `plugin.json`, the bundle is a valid plugin package.